**Channel rules and deleted self-hosted environments**

Channel rules in Claude Tag pick an environment for Slack channels by name pattern, but they don't take over from a workspace or **Slack** page **Environment** setting whose self-hosted environment has been deleted. The rule is skipped and the setting still points at the deleted environment. As a result, new sessions in matching channels can't start until that setting is changed, which takes an Owner.